**What exactly is AI School by MakeBox? I saw it in the Claude marketplace.**

AI School by MakeBox is a plugin in the Claude marketplace that brings MakeBox's AI school to Claude as an MCP App. Its listing describes two core offerings. One is a personal learning path for the learner. The other is a set of practical lessons, whose listed subjects are AI assistants, agents, Codex, coding agents, MCP and SaaS. The marketplace page carries an "Add to Claude" link for adding the plugin. Its components cover working through lessons, starting a project, contacting the school's teacher and being guided along the path.